**`proxy refused the connection` (Claude Code artifact error)**

Claude Code prints this error when Claude reads an artifact through a proxy and the proxy declines to open the tunnel. The proxy involved is the one set in `HTTPS_PROXY` or a related proxy variable. The wording comes in forms like these, each carrying the HTTP status that the proxy returned:

```text
artifact content fetch failed (proxy refused the connection: HTTP 407)
the proxy refused the connection to the artifact's content host (HTTP 502)
```

This wording applies from v2.1.238; earlier versions reported a generic network error.